Hana, a logistics analyst who scripts in Ruby, has defined her weather tools and built a server object, but her file ends right there. She wants it to wait for messages from a desktop AI application.

A Model Context Protocol (MCP) server in the Ruby SDK needs a transport, the channel over which it exchanges messages. To run over stdio (standard input and output), she wraps the server in the stdio transport and opens it:

```ruby
server = MCP::Server.new(
  name: "weather",
  version: "1.0.0",
  tools: [GetAlerts, GetForecast],
  capabilities: { tools: {} }
)

transport = MCP::Server::Transports::StdioTransport.new(server)
transport.open
```

`MCP::Server::Transports::StdioTransport.new` takes the server as its argument, and `transport.open` comes last. With those two lines at the end of `weather.rb`, running `bundle exec ruby weather.rb` starts a server that listens for messages from MCP hosts such as Claude for Desktop.